The `legal_hold` block in a `_log.yaml` matter row, written by the `/matter-intake` skill of Anthropic's litigation-legal plugin (claude-for-legal repository), has seven fields: `issued`, `issued_date`, `scope`, `custodians`, `last_refresh`, `next_refresh` and `released`. The `custodians` field is a list of names. The skill's example fills the block with sample data:

```yaml
  legal_hold:
    issued: true
    issued_date: 2026-02-15
    scope: "Sales org 2023–2026"
    custodians: ["Jane Smith", "R. Chen", "T. Patel"]
    last_refresh: 2026-02-15
    next_refresh: 2026-08-15
    released: null
```